Role requirements for customer-managed encryption keys (CMEK) with Azure Key Vault exist in both Claude and Azure.

- **Claude Platform:** Organization Admin.
- **Claude Enterprise:** Owner or Primary Owner. Some features turn off or change under CMEK, so find out which ones beforehand.
- **Key vault:** the ability to create keys and to assign RBAC (role-based access control) roles on the vault.
- **Entra tenant:** the ability to create service principals, through Application Administrator, Cloud Application Administrator, or an equivalent custom role.